**Q: I came across "Qodo Skills" while browsing add-ons. What is it supposed to be?**

Qodo Skills is a plugin listed in the claude.com marketplace. Its listing describes it this way: "AI agents that integrate code quality, testing, security, and compliance checks into your SDLC." SDLC stands for software development lifecycle, the whole process by which a team builds and ships software. By that description, four kinds of checks (code quality, testing, security and compliance) become part of that lifecycle. In practical terms, the plugin links Claude Code to the Qodo platform so that a team's coding rules and Qodo's pull request review comments can be handled during development work.